**`servers/list` and `servers/show` (MCP Inspector CLI)**

`servers/list` and `servers/show` are Model Context Protocol (MCP) Inspector CLI methods that read a catalog file of servers without connecting to any of them. The first lists the entries, and the second shows the one named by `--server`.

```bash
mcp-inspector --cli --catalog ~/.mcp-inspector/mcp.json --method servers/list
mcp-inspector --cli --catalog ~/.mcp-inspector/mcp.json --method servers/show --server my-server
```

`servers/show` redacts `env` values, sensitive headers and OAuth client secrets. It does not scrub credentials embedded in a server `url` (userinfo or query tokens) or in stdio `args`. Treat raw URL and `detail` fields as sensitive before pasting them into an issue.